**When Claude reads Terminal tabs but won't type in them**

Claude reading Terminal panel tabs yet neither opening nor typing in them, while the person uses the panel as usual, was the expected behavior in certain local Code sessions on macOS and Linux. Claude Desktop v4.23118.0 introduced it in third-party deployments on 2026-11-05. Either of two configurations triggered it: `allowedWorkspaceFolders` being set, or `coworkEgressAllowedHosts` being unset or lacking `*`.